**Is computer use in the Desktop app a different, lighter feature than the one in the Claude Code CLI? I'd rather not manage things through slash commands.**

It's the same capability: Claude opens apps and controls your screen in both. What Desktop adds is a graphical settings page, which suits your preference. There you enable computer use with a toggle in Settings, while the CLI has you enable the `computer-use` server in `/mcp`. Desktop runs on macOS and Windows, and the CLI version needs macOS 14 or later. You set **Denied apps** in Desktop's Settings, and the CLI uses that same list on Claude Code v2.1.339 or later.